A customer support lead took the short setup weeks ago and now finds that one drafted response uses timing her team doesn't follow. In the privacy-legal plugin (anthropics/claude-for-legal), the quick start path probably explains it. On that path the cold-start-interview skill tells Claude to ask only Part 0 (role, practice setting, integrations) and the regulatory footprint, and to write the config with `[DEFAULT]` markers on everything else. The defaults include data processing agreement (DPA) positions, data subject access request (DSAR) timing and privacy impact assessment (PIA) thresholds. The skill's closing message says that output which feels off usually means a default needs tuning, and that the skill will say which.

She can run the whole interview, or redo one part:

```
/privacy-legal:cold-start-interview --full
```

```
/privacy-legal:cold-start-interview --redo <section>
```